A nonprofit operations lead asks Claude to compare project management tools for small teams, then realizes her train leaves in fifteen minutes. She considers carrying the laptop half-open to keep the job alive.

She can close it. In the new Claude experience, where chat and Claude Cowork are merged, more involved tasks keep running in the cloud even after the user shuts the laptop or leaves the page. When she comes back after the task is done, the comparison is waiting in the conversation.

The exception is local work. A task that uses files or apps on her computer needs the Claude Desktop app open, so sorting a folder of receipts on her drive means leaving it running.

The new experience is reaching Pro, Max, and Ultra plans in stages, and Team and Enterprise plans where Chat and Cowork unified is turned on.